**Does my Bedrock or Google Cloud account count as new?**

On Claude Models on Google Cloud (Google managed) and Amazon Bedrock, the deciding date is when the account first used any Claude model on that platform. If that was August 31, 2026 or later, the account is new. The status matters when you edit `tools`, `system`, or a prior message and then send back a thinking block that follows the edit: new accounts get a 400 error. The cause is the check, released September 1, 2026 for Claude Fable 5.1, that nothing before a replayed thinking block has changed.